**Tidying up when a Managed Agents run is finished**

Once a Claude Managed Agents job is done, the session and its environment can both be archived. Order the cleanup in three steps: let the session's status become `idle`, archive the session, and then archive the environment. Both requests carry the `managed-agents-2026-04-01` beta header. With `session` and `env` as the objects returned at creation, the last two steps in the Python SDK are:

```python
client.beta.sessions.archive(session.id, betas=["managed-agents-2026-04-01"])
client.beta.environments.archive(env.id, betas=["managed-agents-2026-04-01"])
```